A furniture restorer keeps everything in exports and downloads, with none of her sales or marketing tools linked to Claude, and she assumes a growth report is out of reach. The growth-pulse skill in Anthropic's Small Business plugin treats uploaded files as a first-class mode, not a degraded one, because many owners like her have no clean connector on the growth side.

Four plain requests cover it. A CRM deal export gives funnel conversion, a monthly sales report gives channel and product performance, the campaign performance CSV from Ads Manager gives campaign return, and pasted recent reviews give sentiment. Claude reads the header row, maps the columns and builds the identical pulse.

If a needed column is absent, Claude names it rather than quietly dropping the view, as in: "there's no source column, so I can't break leads out by channel".